Reflect, Claude's monthly recap, covers three kinds of information. It shows which topics took the user's time, it names the day and the hour when the user was most active, and it offers a few observations about the way that person works with Claude. The Claude changelog listed these contents when it announced the beta on July 9, 2026.